**How to fetch a GitHub identity token for the Claude API with curl**

Workload Identity Federation (WIF) lets a GitHub Actions workflow exchange a GitHub-signed identity token for an Anthropic access token. These steps cover getting the GitHub token, which is an OIDC token in JSON Web Token (JWT) form.

**1. Check what you need.** Before you start, confirm that you have:

- a GitHub repository whose workflow files you can edit and where you can grant `id-token: write`;
- Claude Console permission, in your Anthropic organization, to create service accounts, federation issuers and federation rules;
- your Anthropic organization ID, which the Console shows on its Organization page at `platform.claude.com/settings/organization`.

**2. Grant the permission.** A job that does not explicitly request an identity token receives none from GitHub. Put this block at the workflow level or on the individual job:

```yaml
permissions:
  id-token: write
  contents: read
```

**3. Request the token.** Within the job, the runner provides two environment variables. `ACTIONS_ID_TOKEN_REQUEST_URL` is the address to call, and `ACTIONS_ID_TOKEN_REQUEST_TOKEN` is the bearer credential for that call. Append the audience you want as a query parameter, extract the JWT from the response's `value` field with `jq`, and save it to a file:

```yaml
- name: Fetch GitHub OIDC token
  run: |
    curl -sS -H "Authorization: Bearer $ACTIONS_ID_TOKEN_REQUEST_TOKEN" \
      "$ACTIONS_ID_TOKEN_REQUEST_URL&audience=https://api.anthropic.com" \
      | jq -r .value > /tmp/gha-jwt
```

After this step runs, `/tmp/gha-jwt` contains a token requested for the audience `https://api.anthropic.com`.